A freelance marketer, Tobias, runs social advertising for a bike shop. He wants to build a spring promotion from Claude, but he worries about two things: a half-finished promotion going live straight away, and a budget edit taking effect before he has looked at it.

Meta Ads by OG: Facebook & Instagram Ads, a plugin in the Claude marketplace, speaks to both worries. According to its listing, the plugin lets users create campaigns, ad sets and ads from Claude, and manage budgets, audiences and creatives. The listing also states two defaults: new campaigns start paused, and account changes show a preview first. For Tobias, the spring campaign would be created in a paused state, and a change to the shop's budget would appear as a preview before anything else happens.